`VideoClient` in the Zoom Video SDK for Web has eight participant methods. `getAllUser()` returns every participant as a `Participant[]`, and `getCurrentUserInfo()` returns the current user. `getUser(userId)` and `getSessionHost()` return a `Participant` but may return `undefined`. `getSessionInfo()` returns a `SessionInfo`. The role checks `isHost()`, `isManager()` and `isOriginalHost()` return booleans about the current user.

```
getAllUser()          -> Participant[]
getCurrentUserInfo()  -> Participant
getUser(userId)       -> Participant | undefined
getSessionHost()      -> Participant | undefined
getSessionInfo()      -> SessionInfo
isHost() / isManager() / isOriginalHost() -> boolean
```